Priya, a developer at an investment research firm, ran four quarterly reports through a model and pasted the results into one long string. Two of the blocks held nearly identical tables, and she could no longer tell which numbers belonged to which quarter.

The Claude Cookbook recipe "Using Haiku as a sub-agent" (published March 13, 2024, written in Python with the `anthropic` library) shows a fix. A sub-agent here is a Claude Haiku 5.5 call that extracts information from an earnings PDF. In the displayed results, every sub-agent's output sits inside an XML tag that carries its quarter as an attribute:

```
<info quarter="Q3"># Apple Inc. Earnings Analysis – Q3 FY2023
...</info>
<info quarter="Q2"># Apple Inc. – Q2 FY2023 Earnings Document Analysis
...</info>
```

With labels like these, Priya's combined text keeps each block of data tied to the quarter it came from. In the recipe, Claude Opus 5.5 then writes the final answer about net sales across the year.